Some Claude API calls can keep failing in a Claude Code session behind the self-hosted Agent Proxy even after the key's organization has been allowed. The remedy for a program that depends on those calls is to run it outside the session. Allowing a Claude Console organization in the first place takes its full ID, which you copy from platform.claude.com/settings/organization into the proxy's `SELF_HOSTED_AGENT_PROXY_EXTRA_ALLOWED_ORG_IDS` environment variable. Only organizations under your control belong there, since all sessions behind the proxy can send data to them.